**Q: My MCP client calls Claude in a tool loop. How do I guard against incomplete answers and loops that never finish?**

Add two checks. First, read `stop_reason`, which says why Claude stopped, so that a cut-off or refused reply isn't mistaken for a complete one. The Python client from the Model Context Protocol (MCP) tutorial handles `max_tokens` by showing the partial reply and saying it is incomplete, and handles `refusal` by saying that Claude declined. On `tool_use` it runs the tools and continues. Anything else, usually `end_turn`, counts as complete.

Second, cap the tool loop so that a query that never settles still returns. The tutorial client uses a constant, which you can adjust to allow more or fewer rounds of tool calls per query:

```python
MAX_TOOL_TURNS = 10
```